Two developers share work on an inventory assistant for a bicycle shop, one on a Mac and one on Windows. After signing in to the Claude API from the terminal, each wants to know where the sign-in was saved so they can inspect its settings.

When `ant auth login` succeeds, the Anthropic CLI (`ant`) stores a profile, meaning a named set of settings and tokens, under `$ANTHROPIC_CONFIG_DIR`. The default folder is `~/.config/anthropic/` on Linux and macOS, and `%APPDATA%\Anthropic` on Windows. On Linux and macOS with `XDG_CONFIG_HOME` set, `ant` uses `$XDG_CONFIG_HOME/anthropic`.

Each profile is split across two files inside that folder:

```
configs/<profile>.json       # settings
credentials/<profile>.json   # tokens
```

The settings they want to read are in the `configs` file, and the tokens are kept apart in the `credentials` file. `ant auth status` prints the folder in use as `Config dir`.